A support manager downloads the whole company's Claude add-on usage and then deletes rows until only two tools, used by her own team, remain. The API can do the narrowing.

Get Plugin Usage (`GET /v1/organizations/analytics/plugins`, beta organization analytics in the Claude API) takes `filter[]` entries written as `dimension:value`. The supported dimensions are `plugin_name`, `product`, `rbac_group_id` and `user_id`. Repeating the parameter within one dimension means OR, and combining dimensions means AND:

```
GET /v1/organizations/analytics/plugins?date=2026-04-20&filter[]=plugin_name:ticket-triage&filter[]=plugin_name:reply-drafts&filter[]=rbac_group_id:{id}
```

This returns either plugin, limited to users in that RBAC group. A request accepts at most 100 filter entries, and an unsupported dimension returns 400.